An Enterprise user who wants to work from the web or a mobile device needs an owner to enable access first, while a Team user on those platforms is using a beta. Pro, Max, and Ultra subscribers have web and mobile access as well. On desktop the picture is simpler, since each of the five paid plans (Pro, Max, Ultra, Team, and Enterprise) includes it. These are the availability rules for Claude Cowork.